**A passing scan on the plugin, an unserved version behind it**

Seeing `pass` on a Claude Enterprise plugin says nothing about a newer version that is stored and waiting for its content scan, because the plugin-level `content_scan` does not cover that version. A change detector keyed on timestamps can miss it as well, since `updated_at` might not move when the version is stored. Accurate status comes from reading the waiting version directly, which is normally the newest one, through the Plugins API endpoint `GET /v1/organizations/plugins/{plugin_id}/versions/{version}`.